**Questions reviewers ask about Transcript files**

These answers apply to Enterprise Frontier Safeguards, which is in beta. In it, Anthropic sends a Safety Case, a request that your team investigate a set of messages, to your Case bucket.

*Where do I read the flagged prompt?* Open the Transcript, a readable JSON copy of one message that holds your prompt and Claude's response. Each entry in the Safety Case file's `transcripts` list has an `object_key` that gives the location, or `null` if Anthropic kept no copy.

*Is it identical to what we sent?* No. MCP server tokens are redacted, thinking blocks are removed, and a placeholder can stand in for an image or a document.

*Which fields will I see?* There are eight: `id` (the message ID), `request`, `response`, `request_time` (when Anthropic recorded the message), `organization_uuid`, `workspace_uuid`, `source` (where the message came from), and `schema_version`. Both `request` and `response` follow the Messages API format, and `response` can be `null`.

*How do I find the end user?* Look at `request.metadata.user_id`, because `request` includes the `metadata` parameter that you sent.

*Why doesn't the workspace value start with `wrkspc_`?* The `workspace_uuid` field holds the workspace's UUID, which is a different identifier from its `wrkspc_` ID. It is `null` when the message names no workspace.

*Why does `user_id` start with `sesn_`?* The message came from a Claude Managed Agents session, and the value is the session's ID instead of your own user ID. Such a Transcript has `request.model` set to `claude-managed-agents` and a `null` response. Its `request.messages` is placeholder text whose wording can change, so don't parse it.